**Q: My Claude Code plugin ships a JSON config and a Markdown template. I assume a command can pull both in with the ordinary @ file reference, as long as I point it at the plugin's folder. Correct?**

Correct. The command-development skill in the plugin-dev plugin (anthropics/claude-plugins-official) combines the @ file-reference syntax with `${CLAUDE_PLUGIN_ROOT}`, the environment variable for the plugin's root. To load a plugin configuration file, write:

```markdown
@${CLAUDE_PLUGIN_ROOT}/config/config-name.json
```

To bring in a plugin template to use for generation, write:

```markdown
@${CLAUDE_PLUGIN_ROOT}/templates/template-name.md
```

The skill's example `commands/gen-api-docs.md` shows the template form in use. It references `@${CLAUDE_PLUGIN_ROOT}/templates/api-documentation.md` next to `@$1`, the API file passed as the command's first argument, and asks for documentation that follows the template's format.